**Q: A teammate's repo has custom skills, commands and a couple of agents for Claude Code. None of them show up for me, and there's a notice saying they "were not loaded". What's holding them back?**

If the notice reads like this, the repository hasn't been trusted yet:

```
Skills, commands and agents from ... were not loaded: that repository isn't trusted yet
```

Claude Code's workspace trust governs this behavior. Skills, commands and agents that come from an untrusted repository are left unloaded, and the notice covers all three kinds together. The thing to resolve is the repository's trust status, which the message names as the reason.